`filter[]` scopes the results of the Claude API's beta Get Connector Usage endpoint (Claude Enterprise plan, `read:analytics` scope). Each entry has the form `dimension:value`, for example `filter[]=rbac_group_id:{id}`, and a request may carry at most 100 entries. Repeated entries within one dimension are combined with OR; entries across dimensions are combined with AND. The supported dimensions are `connector_name`, `product`, `rbac_group_id` and `user_id`. Any other dimension returns 400.

```
GET /v1/organizations/analytics/connectors?date=2026-03-02&filter[]=product:chat
```